The team behind a contract summarizer tuned their request settings for one Claude model. To recover from declines, they copy the whole request, swap the `model` value and resend it, assuming that a retry gets special leniency.

It gets none. When application code retries after `stop_reason: "refusal"`, the second model validates the incoming Claude API request the way it validates any other. Every setting has to fit the model that receives the retry, and having suited the first model is not enough.

For a loop that goes from `claude-haiku-5-5` to `claude-sonnet-5-5`, this means reviewing the request against Claude Sonnet 5.5 and adjusting whatever does not fit before sending. Anthropic provides a checklist for this, titled "Settings to change in your own retry", which lists what to check in a hand-written retry.